**Saving the company profile to disk**

Seven fields capture what a single-company earnings preview knows after setup: ticker, full company name, industry, market cap with its as-of date, next earnings date, next earnings quarter, and a business description of 2-3 sentences. The quarter label is copied in Q# FY#### form with no changes from the API response:

```
NEXT_EARNINGS_QUARTER: [Q# FY#### exactly as returned by API]
```

Once Phase 1's calls are done, Claude is told to put these fields straight into `/tmp/earnings-preview/company-info.txt`. The instruction comes from the `earnings-preview-single` skill in the S&P Global plugin, hosted in anthropics/financial-services.